**Sorting what Zoom MCP search returns**

An AI summary, a document linked to a meeting, a recording or a related asset belongs to one group of Zoom MCP results. A cloud recording reference or a transcript-capable resource belongs to another. The first group is called recap-oriented and the second recording-oriented. These are the two result families that the Zoom plugin's `zoom-mcp` skill, published in Anthropic's knowledge-work-plugins repository, singles out as mattering most for search and retrieval.